A maintainer of internal tooling is chasing a stubborn bug in Anthropic's Java client library and reruns the tests many times an hour. Each run brings a fake API up and takes it down again, and he would prefer one that stays on.

In the anthropics/anthropic-sdk-java repository, most tests run against a mock server generated from the OpenAPI spec, and `./scripts/test` normally starts one and shuts it down when it finishes. To keep a server running across several test runs, he starts it himself first, in either of two modes:

```sh
$ ./scripts/mock --daemon   # background, on 127.0.0.1:4010
$ ./scripts/mock            # or in the foreground
```

With `--daemon` the server runs in the background on 127.0.0.1:4010, and without the flag it runs in the foreground. `./scripts/test` then detects the running server and reuses it.